Late in the day, an account manager learns that some parts from a rejected lot were delivered to a buyer. Everyone is busy sorting stock, and telling the buyer could easily slip until next week.

The `ncr-writeup` skill in Anthropic's Claude for Manufacturing plugin ties that message to the nonconformance report (NCR). If containment places any suspect parts at or past a customer, the skill tells Claude to draft the escape notification, the notice to that customer, as the immediate next output. The required content and the contractual clock are stated at the top. The draft is chained straight off containment so nobody has to remember it separately, under time pressure, against a 24 to 48 hour window. The skill states that missing that window is a bigger problem than the defect.